In Claude Code's plan mode, shell commands can be handled in two ways: the auto mode classifier reviews them, or you get prompts. A person who prefers prompts sets `useAutoModeDuringPlan` to `false`. Where the key is placed matters, because project settings in `.claude/settings.json` don't accept it. The valid locations are the user file, the local file `.claude/settings.local.json`, and the managed settings that an organization deploys.